Material reported to NCMEC under 18 U.S.C. § 2258A is an example of records that Anthropic is required by law to retain. Such records may be kept under Anthropic-managed encryption even when a customer has its own key. Two other narrow grounds exist: an exigent risk of serious harm, and a violation of Section D.4 of Anthropic's Commercial Terms of Service or equivalent terms. Together the three make up limited preservation outside a customer-managed encryption key (CMEK).